**Why an SDK upgrade changes Skill types: a textbook passage with Go as the example**

Typed SDKs describe API responses with named types, so a change in response shape becomes a change in code. The Claude Skills API, which manages Agent Skills (folders of instructions, scripts and resources), has two sets of shapes: those returned with the `skills-2025-10-02` beta header and those returned without it. Go SDK 1.68.0 marks the boundary for Go, as 2.59.0 does for Java.

Releases below the boundary are typed to the beta shapes. A Go program built on those types should remain on a release before 1.68.0 until its migration is ready.

From 1.68.0, `client.Beta.Skills` stops sending the header and returns what `client.Skills` returns. Three consequences follow.

The first concerns fields. A Skill's label arrives as `display_name` rather than `display_title`, and its newest version is identified by `latest_version_id` rather than `latest_version`. A test that compared `source` with a string must read `source.type` instead.

The second concerns the names of response types. The beta namespace uses `BetaSkill`, `BetaSkillVersion`, `BetaDeletedSkill` and `BetaDeletedSkillVersion`. It also accepts beta names through `Betas` for Skills features that are still in beta.

The third is a reused name. `BetaSkill` formerly meant the Skill reference placed in a container in the beta Messages types. It now means the Skill resource, and the reference type is `BetaContainerSkill`, with its fields unchanged:

```json
{"type": "anthropic", "skill_id": "xlsx", "version": "latest"}
```

Code that built such a reference as a `BetaSkill` needs the new name. The arrangement parallels the non-beta types, where `Skill` is the resource and `ContainerSkill` is the reference.